# The SessionStart hook event in Claude Code

A hook in Claude Code is a handler that executes automatically when a given lifecycle event fires. `SessionStart` is the event for the opening of a session. It runs both when Claude Code begins a new session and when it resumes one that already exists. Typical jobs for it are loading development context, such as existing issues or recent changes to the codebase, and setting up environment variables.

Hooks in general can be shell commands, HTTP endpoints, MCP tool calls, LLM prompts, or subagents. `SessionStart` accepts a narrower set: only hooks with `type: "command"` or `type: "mcp_tool"` are supported.

A matcher determines whether a hook runs when its event fires. For `SessionStart`, the matcher value describes how the session was initiated, and there are five values:

- `startup` applies to a new session.
- `resume` applies to `--resume`, `--continue`, and `/resume`.
- `clear` applies to `/clear`.
- `compact` applies to compaction, whether automatic or manual.
- `fork` applies to a new session forked from an existing one.

Forking deserves a closer look because four different actions lead to it. Adding `--fork-session` to `--resume` or `--continue` produces a fork. So does the background copy made by `/fork`, the `/branch` command, and moving a conversation to the background.

Consider a developer who wants a list of open issues loaded only for brand-new sessions. A command hook matched on `startup` does that. Another developer who wants fresh context after the conversation is compacted matches on `compact` instead. Someone who runs `--continue` together with `--fork-session` triggers the `fork` matcher, because the result is a new session forked from the old one.